**My PR to k12-teacher-skills is tiny, so I assume it can merge without a review, probably in a day or so?**

No. In the anthropics/k12-teacher-skills repository on GitHub, the review rule covers all pull requests: at least one maintainer has to review each one before it is merged, and the contributing guide makes no exception for small changes. On timing, the maintainers say, "We aim to provide initial feedback within a week or two." That is a stated aim rather than a guarantee, and it refers to the first feedback you receive, not to when the pull request is merged.